Three weeks before a Model Context Protocol (MCP) specification release, a technical writer who produces training material thinks of a nicer way to phrase one requirement. He wants to know whether it can still go in, and when he can get final material for his course.

At that point the hard freeze is in effect. SEP-3398, the MCP process proposal accepted on 2026-10-14, sets the hard freeze 1 month before release and restricts specification changes from then on to emergencies. A stylistic improvement is not an emergency, so it would not qualify during that last month. On release day, three things are published: the specification, the release notes, and readiness guidance. Those are the items to build his final course material on. The published release calendar gives the exact dates for both milestones.